**Page numbers start at 1, so surely the last page is included?**

*I get that character offsets in Claude citations are half-open. For PDFs I figured the range reads the human way.*

The starting number changes between document types, but the treatment of the end does not. In Claude API citations, every end position is exclusive:

- Character indices, used for plain text documents, count from 0.
- Content block indices, used for custom content documents, count from 0 and refer to that document's `content` list.
- Page numbers, used for PDFs, count from 1.

A PDF citation running from 4 to 6 covers pages 4 and 5. A block range from 0 to 2 covers the first two blocks, and characters 0 to 20 stop at position 19.